**We run on a Claude Console organization. Can I organize our developers with the `rbac_groups` endpoints I keep seeing mentioned?**

No. The Admin API's group endpoints, `/v1/organizations/rbac_groups` and the `/members` paths beneath it, are available only to Claude Enterprise (claude.ai) organizations. A Claude Console (Claude Platform) organization has no access to them, even though both organization types share the base path `https://api.anthropic.com/v1/organizations/`.

If your company also has a Claude Enterprise organization, you call the group endpoints there with an Enterprise Admin API key, and the scope follows the HTTP method:

- `GET` requests need `read:rbac_groups`.
- `POST` and `DELETE` requests need `write:rbac_groups`.

A key with the read-only `read:org_audit` scope can make the group `GET` calls as well.